Which skills account for the most spend, and how much goes to each product per day? A member on a usage-based Claude Enterprise seat finds these answers in Settings > Usage, provided the organization is on usage-based billing and hasn't switched off the Member analytics setting. The skill ranking runs from the start of the current month through yesterday and uses estimated costs rather than billed amounts. It is labeled "Spend by skill" and shares the page with daily spend by product.